A pull request from a dependency bot bumps the Claude SDK in the back-office tooling of a freight ferry operator. All requests in the test run succeed, and the reviewer is inclined to merge.

Successful requests prove little here. Newer SDK and `ant` CLI releases send API version `2026-10-21` by default, and on that version several organization-management responses omit old fields without any error. The reviewer searches the code for each one:

| Area | Old | New |
| --- | --- | --- |
| RBAC (role-based access control) groups | `roles` | `role_ids` |
| RBAC group members | `group_id` | `rbac_group_id` |
| RBAC roles | `name` | `display_name` |
| Rate limits | `group_type` | `group.type` |
| API keys | `workspace_id` | `scope` (different values) |
| Claude Enterprise Analytics per-user usage and cost reports | `actor.email` | `actor.email_address` |
| Claude Enterprise Analytics activity summaries | `summaries` | `data` |

Every read of an old field must move to its replacement before the upgrade is merged.